**Q: What causes `profile_info_required` from QuickBooks?**

According to the content-strategy skill in Anthropic's Small Business plugin, the cause is a QuickBooks business profile that was never set up. New QuickBooks users often skip that step, which records details such as the industry and the business name. When the skill then tries to pull profit and loss (P&L) data, the QuickBooks connector returns the `profile_info_required` error.

The skill lists this among its gotchas because the error is a dead end that frustrates the user. In its bad example, someone asks "What should I post?", the skill calls `profit_loss_quickbooks_account`, an error comes back, and the person is confused about what to do next.